**Q: If lots of agents ask the Lyrenth plugin for the same popular page, each request hits that website's server separately, doesn't it?**

According to Lyrenth's listing in the Claude marketplace, that isn't how it works. Reads resolve through Lyrenth's shared cache, so a page that many agents want is served "without hammering the origin," in the listing's words. The origin is the site that hosts the page. The cache is shared and belongs to Lyrenth, which is what lets it serve a page that is in demand across many agents. What an agent receives from a read is an AIDocument, Lyrenth's name for clean Markdown plus the page's title, description and structure.